Three practical questions come up when a scientist brings Claude into research. How can AI help analyze sensitive data if the data is never shared? How does one request an answer that shows its code, assumptions and sources so that it can be checked? How does one delegate an entire workflow and test whether the output deserves trust? Answering these is the stated aim of "AI Fluency for Scientists," a beta course on Claude Academy.